The Rivet Reference Map, part of the rivet-sdk skill in the partner-built Zoom plugin for Claude, names three canonical sources of documentation for Zoom's Rivet. The product docs are at developers.zoom.us/docs/rivet/. The JavaScript docs are at developers.zoom.us/docs/rivet/javascript/. The TypeDoc reference, whose module index lists the modules of the `@zoom/rivet` package, is at zoom.github.io/rivet-javascript/modules.html.